Reviewing logs from a chess-coaching app, a developer sees that Claude Opus 5.6 declined a turn and Claude Opus 5.5 answered it. He wonders whether the second model built on the first one's reasoning, whether he was charged for passing that reasoning along, and whether he should write code to filter it out.

Claude Opus 5.5 is a permitted fallback model of Claude Opus 5.6, and no permitted fallback model can read the thinking of the model that declined. The answer was produced without that reasoning. The Claude API drops thinking blocks that a model can't read, returns no error and doesn't bill them.

No filter is needed with server-side or client-side fallback, since both handle earlier `thinking` and `redacted_thinking` blocks automatically. In a hand-written retry that sends a fallback credit token, the blocks must be sent unchanged.